**Telling which MCP server an event or toolset belongs to**

When an agent uses several Model Context Protocol (MCP) servers, MCP tool events in the session event stream carry a label that identifies the server. The same label ties an `mcp_toolset` entry to its server through `mcp_server_name`. In Claude Managed Agents, a beta product, that label is the `name` chosen for the server in `mcp_servers`. These Python arguments to agent creation show the two values matching:

```python
mcp_servers=[
    {"type": "url", "name": "github", "url": "https://api.githubcopilot.com/mcp/"},
],
tools=[
    {"type": "mcp_toolset", "mcp_server_name": "github"},
],
```